**Before archiving a Managed Agents vault, I loop through its credentials and archive each one so no token gets left behind. Is that loop necessary?**

You can drop it. In Claude Managed Agents (beta), archiving a vault, the collection of credentials that belongs to one end user, cascades to every credential inside it. One request does the work:

```
POST /v1/vaults/{id}/archive
```

The secrets are purged, so no token stays stored, and the records are kept for auditing. If you subscribe to webhooks, expect a `vault.archived` event plus a `vault_credential.archived` event for each underlying credential. Check your session-creation code first, because future sessions that reference the archived vault fail, although sessions already running continue.